Looking up device information in Zoom involves five APIs: Get ZDM group info, Get ZPA version info, Get Zoom Phone Appliance settings by user ID, Get device detail and List devices. In the list of classic OAuth scopes that ships with the partner-built Zoom plugin for Claude, the five share one scope. Though described there as "Manage device", it carries the read-style name `device:read:admin`.